After writing an alerting function, freelance developer Amara has it decorated and ready but attached to nothing. She asks how loose Python functions get bundled into a single unit in Anthropic's agent-sdk-workshop.

The Agent SDK's `create_sdk_mcp_server()` does the bundling by grouping `@tool` functions into a server. It is called with three arguments: `name`, `version` and `tools`.

```python
notifications_server = create_sdk_mcp_server(
    name="notifications", version="1.0.0",
    tools=[send_slack_message],
)
```

`name` and `version` are strings. `tools` is a list of the decorated functions themselves, so `send_slack_message` appears without quotation marks. The list can hold several functions, as the workshop's knowledge server shows with `search_knowledge_base` and `read_document`. In the shared library, `02-breakouts/_shared/tool_library.py`, Amara places this call after her functions and then refers to `notifications_server` in the `TOOL_CATALOG` dict at the bottom of the file.